To compare what members of a Claude Enterprise organization have spent with the spend limits that apply to them, an admin opens Organization settings instead of Analytics. One page there sets the two side by side, which helps with the question of whether anyone is reaching a limit. That page is the Usage page.